Gaps between written policy and actual practice are flagged by a Claude plugin that also prepares data subject access request (DSAR) responses within statutory timelines, triages privacy and data protection impact assessments (PIAs and DPIAs), and checks data processing agreements (DPAs) against a playbook. Anthropic released it as Privacy Legal. Workplace matters, from hiring and termination to investigations, leave deadlines and worker classification, along with policy drafts that include state-specific rules, belong to Anthropic's Employment Legal plugin.